A Claude Pro subscriber who agrees to let chats and coding sessions improve Claude does not have that material used with an email address or other user ID still attached. The connection to the ID is removed first, automatically, and the same holds for Free and Max accounts that give this permission. Anthropic refers to this safeguard as de-linking the data from the user ID.